**The easiest stream to debug against**

Debugging missing video is simpler with a stream that the developer can control, and the easier one to control is their own. For that reason, subscribing to your own video first is the suggested test when raw capture in the Zoom Windows Meeting SDK yields no frames. The suggestion comes from the raw video capture guide of the Zoom plugin, a Claude plugin in Anthropic's knowledge-work-plugins repository.